A hospital supplier is replacing its company login system, and Mei, the identity engineer, wants to try the new one with Claude on the real email domain before thousands of colleagues notice it.

Split domains allow this trial. They let one verified domain use more than one identity provider (SSO application), and they are in beta for parent organizations enrolled in centralized management, on Enterprise plans and Claude Platform.

Mei sets the new provider to "Hidden at sign-in" under **Single sign-on** on its page, then adds it to the domain next to the old one. Hidden, it appears on no sign-in page. She tests by opening its tile in the identity provider's app dashboard, which works if that provider shows a tile, and Claude asks her to confirm her email address. When the test passes, she shows the new provider and removes the old one.